**I've always saved only the assistant's text into my message history. Now that I've enabled compaction on `claude-opus-5-6` in Python, that's still fine, right?**

No, that habit drops something the Claude API needs. Compaction is the beta feature (`compact-2026-01-12`) that summarizes earlier context server-side, available on Claude Fable / Mythos 5, 5.1 and 5.2, Opus 4.6+, and Sonnet 4.6+. It returns a `compaction` block, and you must send that block back on subsequent requests. Storing the extracted text alone discards it.

Put the whole content list in the history, and pull out the text separately for display:

```python
messages.append({"role": "assistant", "content": response.content})
reply = next(block.text for block in response.content if block.type == "text")
```

Here `response` is the result of `client.beta.messages.create`.